Before the libraries for a Windows Zoom Meeting SDK project can be installed, a C++ package manager has to be in place. The commands below fetch it into `C:\vcpkg` with `git clone`, bootstrap it with `bootstrap-vcpkg.bat`, and finish with `integrate install`:

```powershell
git clone https://github.com/Microsoft/vcpkg.git C:\vcpkg
cd C:\vcpkg
.\bootstrap-vcpkg.bat
.\vcpkg integrate install
```

The package manager is vcpkg, and this sequence appears under "Required Tools" in the Zoom plugin's Meeting SDK Windows reference, part of Anthropic's knowledge-work-plugins repository.